**Why a mod turned on through claude.ai can be refused**

An organization might enable a mod for its members on claude.ai and then find that Claude Code refuses it. Such a mod (a plugin that executes code in Claude Code) is treated as a user's mod, and user mods are refused when managed settings contain `allowManagedModsOnly`. Only mods counting as the organization's skip that check and keep running. Where there are no mods of that kind, the option leaves every installed mod's hooks unrun.